Beatriz maintains an agent for a catering company's ordering system. Her callback draft returns `"decision": "approve"` in one branch and `"decision": "reject"` in the other, with a single text meant to serve as both explanation and warning.

Neither value fits the Python Agent SDK (`claude-agent-sdk`). The synchronous hook return type, `SyncHookJSONOutput`, has three optional decision fields. The only allowed value of `decision` is `"block"`. `reason` gives the reason for the block, and `systemMessage` is a warning message for the user. When nothing needs blocking, she leaves `decision` out. A blocking return value looks like this:

```python
{
    "decision": "block",
    "reason": "The order total exceeds the daily limit",
    "systemMessage": "Large order held back",
}
```

Values such as `"allow"` and `"deny"` belong to a different field, `permissionDecision`, which a `PreToolUse` hook returns inside `hookSpecificOutput`.